Claude Managed Agents can be reached through Amazon Bedrock, where it is currently in beta. On that platform AWS is both the operator of the service and the party that bills for it. A developer's application addresses its requests to Amazon Bedrock and signs each one with the developer's AWS credentials.